An API key stored in an environment variable or a settings file is readable by one kind of Claude Code extension, which can also write to any file your account can write to, launch programs, and send network requests. That extension is a mod: a plugin that changes how Claude Code looks and behaves by handling events from inside it. A loaded mod acts on your machine as you, with the same permissions you have, which is why its author and the marketplace it comes from need to be ones you trust before you install it.